**Wrong credential or stripped header in MCP tunnel setup**

Supplying a connect token or a Developer API key where the setup token belongs makes MCP tunnel setup fail in Claude Enterprise, and so does a setup token that has stopped being valid. Running setup with a new token resolves those cases. Before doing that, rule out a forward proxy that drops `anthropic-beta`, since that case is fixed by letting the header through. All of these causes produce status 401 in the setup log.